To read one meeting or webinar summary from the Zoom Meetings API, an app calls `GET /meetings/{meetingId}/meeting_summary`, operation `Getameetingsummary`. Sending `DELETE` to that path removes the summary through `Deletemeetingorwebinarsummary`. Listing an account's meeting or webinar summaries uses the plural path with no meeting ID, `GET /meetings/meeting_summaries`, named `Listmeetingsummaries`. These three operations form the Summaries tag, as inventoried by the partner-built Zoom plugin in anthropics/knowledge-work-plugins.

```http
GET https://api.zoom.us/v2/meetings/meeting_summaries
GET https://api.zoom.us/v2/meetings/{meetingId}/meeting_summary
```